# How to fetch a Plugin by ID with curl

These steps call Get Plugin, the Claude Plugins API endpoint that returns one Plugin as a `BetaPlugin` object. They work for Claude Enterprise organizations only; Claude Platform (Claude Console) organizations and organizations with HIPAA readiness enabled do not have the Plugins API.

**1. Pick a key the endpoint accepts.** Use an Admin API key that carries either `read:plugins` or `read:org_audit`. A Compliance Access Key with `read:compliance_org_data` also works, but that scope is honored only while the Compliance API is enabled. Store the key in `ANTHROPIC_API_KEY`.

**2. Set the Plugin's ID.** The value is a string that starts with `plugin_`:

```bash
PLUGIN_ID=plugin_01JyHfbRkZvD1gW7oTqXc3Ne
```

**3. Send the request.** The ID goes at the end of the path `/v1/organizations/plugins/{plugin_id}`, and the key goes in a bearer `Authorization` header:

```bash
curl https://api.anthropic.com/v1/organizations/plugins/$PLUGIN_ID \
    -H 'anthropic-version: 2026-10-21' \
    -H "Authorization: Bearer $ANTHROPIC_API_KEY"
```

**4. Keep the version header.** The command above leaves out `anthropic-beta: ce-plugins-2026-09-01`. That is allowed, since the endpoint accepts the beta header without demanding it. Leaving it out has one consequence: the request is then obliged to include `anthropic-version`, which is why the second line of the command cannot be dropped.

A successful call answers with status 200 and a JSON body whose `id` is the Plugin's ID and whose `type` is `"plugin"`.